An invoice-extraction script written in Python asks whether its Claude model can return output in a fixed structure. The check is one long chain of attributes, and a reviewer points out that the chain would break if the first link were empty.

The reviewer is right. In the Python SDK, a model object from the Claude Models API has a `capabilities` field that is either a typed object or `None`. Code should guard the field first and then follow the capability path to its leaf, where `.supported` holds the answer:

```python
m = client.models.retrieve("claude-opus-4-8")

if caps := m.capabilities:
    can_structure = caps.structured_outputs.supported
```

The `:=` assignment names the object `caps` and skips the block when it is `None`. The final `.supported` matters as well: `caps.structured_outputs` is the entry for the feature, and its `.supported` value says whether the model has it.